A fifth-grade teacher notices that a filled-in reference table appears in her lesson plan but not on the worksheet, while a blank number line appears on both. She suspects a printing error.

The split is deliberate in the math mapping of the `k12-lesson-plan-creation` skill, from Anthropic's k12-teacher-skills repository. The visual scaffold is registered as its own `shared` key in `lesson.json`, for example `shared.hundreds_chart`, `shared.prices_table` or `shared.tape_diagram`. It is a `data_table`, `number_line` or `fill_table` block, pulled into the lesson plan next to the rationale.

It reaches the student page only when students work with it: a blank organizer, a number line to mark, or the data set the problems analyze. A worked reference table stays teacher-side, because printing it "gives away the thinking".